**The organization-wide installation setting and the marketplace default**

The organization-wide installation setting, in the Claude Enterprise Plugins API, is the value that applies to an organization-owned plugin across the whole organization, unless a group's setting overrides it for that group's members. A plugin can inherit this value from its marketplace's default. Writing the setting, for example as `not_available`, ends the inheritance: the plugin now holds a setting of its own. Removing that setting afterwards puts the plugin back on the marketplace default.